Code Review for Claude Code, the pull request review feature on Team and Enterprise plans, is set up on GitHub Enterprise Cloud with data residency (`.ghe.com`) by an Owner of the Claude organization. The Owner follows the GitHub Enterprise Server admin setup and enters the `ghe.com` hostname. The setup flow is shared even though the data residency product differs from self-hosted GitHub Enterprise Server.